A travel blogger's developer, Hana, has a folder of JPEG landscape photos and wants Claude to describe each one. Nothing is urgent, so she would rather queue them all than send them one by one.

The Message Batches API, which handles many Messages requests asynchronously at a 50% cost reduction, accepts requests that include images. The picture goes inside `params`, in the user message, whose `content` becomes a list of blocks. An image block comes first, followed by a text block with the question. In Python, with `image_data` holding the base64 string of the file:

```python
request = {
    "custom_id": "image-analysis",
    "params": {
        "model": "claude-sonnet-5-5",
        "max_tokens": 1024,
        "messages": [{
            "role": "user",
            "content": [
                {"type": "image", "source": {"type": "base64", "media_type": "image/jpeg", "data": image_data}},
                {"type": "text", "text": "Describe this mountain landscape."},
            ],
        }],
    },
}
```

She submits a list of such requests with the Anthropic Python SDK call `client.beta.messages.batches.create(requests=batch_requests)`.